A subscription business's finance lead has closed the quarter below forecast, and leadership wants to know the cause. The model she extended with Claude still shows projected figures for that quarter.

She can continue the conversation and ask Claude to replace the projections with actual results, then split the gap by driver. Claude Academy's inherited-spreadsheet use case gives this sample follow-up:

"Q4 2025 closed at $8.2M revenue versus the $8.5M forecast. Update the model with actuals and break down the variance—how much came from customer count versus ARPU versus churn? I need to explain the miss to leadership."

ARPU is average revenue per user, and churn is customer loss. She swaps in her own quarter, figures and drivers to see where the forecast diverged from reality.